# Design note: what a long conversation must retain after an async tool call

**Context.** Our agent uses async tools on the Claude Messages API. It answers `run_tests` with a `tool_result` marked `status: "running"` and sends late results, meaning more `tool_result` blocks for that call, until a final one ends it. We want to trim old messages and retire tools as a session goes on. The API reads a call's state only from the conversation, and trimming has to respect these rules.

**Message history**

| State of the call | What stays in `messages` |
| --- | --- |
| Still running | The call and every one of its results |
| Ended, with a later result still in `messages` | The call and its first result |

The trimmer therefore treats a running call as untouchable. For an ended call, it may remove the call and the first result only when no later result of that call remains.

**Tool definitions.** A tool that had an async call keeps its entry in `tools` for the remainder of the conversation. Ending the call doesn't release it, and a request that omits the definition gets a 400 error.

**Retiring a custom tool.** Since deleting the definition is ruled out, there are two routes:

- On a model that supports mid-conversation tool changes (in beta), withdraw the tool with a `tool_removal` block while its definition stays.
- On any other model, reply to new calls with a `failed` result explaining that the tool is no longer available. That result's `content` must be non-empty text.

**Job output.** Once the final result for a call has gone out, the call is closed on our side too. Output that the job emits afterward is dropped and never added to `messages`.